**Briefing: the WordPress plugin in the Claude marketplace**

The Claude marketplace carries a plugin named WordPress at claude.com/marketplace/plugins/wordpress-com, under the tagline "Build & publish with WordPress". Its purpose is to let a person build and manage WordPress sites through a conversation.

*What it does.* The marketplace listing describes two kinds of work. The first is creating a site: the user describes a business, a portfolio or a store, and according to the listing receives a complete site tailored to their needs. The second is working on a site the user already has, where the plugin can refine pages, update menus, connect a domain, check traffic and update the design.

*Which sites qualify.* The listing says that the plugin works with any site built on WordPress.com or through the Jetpack plugin. Setting up the connection requires the user to authenticate through WordPress.com, after which the chat can begin.

*Who controls changes.* "You stay in control," the listing states, and it names two choices that belong to the user. One concerns scope: what the agent can do on each site. The other concerns approval: whether the agent asks before every change or goes ahead on its own.